# Decision guide: which `count_tokens` call fits the platform

Claude's token counting method, `count_tokens`, measures a Message without creating it. The URL and the authentication depend on where the application reaches Claude. The three curl calls compared here all send a POST with `Content-Type: application/json` and `anthropic-version: 2026-10-21`.

**When the application holds an Anthropic API key, call the Claude API.** A bearer token authenticates the request:

```bash
curl https://api.anthropic.com/v1/messages/count_tokens \
    -H 'Content-Type: application/json' \
    -H 'anthropic-version: 2026-10-21' \
    -H "Authorization: Bearer $ANTHROPIC_API_KEY" \
    -d '{"messages": [{"content": "Hello, world", "role": "user"}], "model": "claude-opus-5-5"}'
```

**For Amazon Bedrock, use the `bedrock-mantle` host.** The URL is `https://bedrock-mantle.$AWS_REGION.api.aws/anthropic/v1/messages/count_tokens`, the model ID is `anthropic.claude-opus-5-5`, and these options authenticate the call:

```bash
--aws-sigv4 "aws:amz:$AWS_REGION:bedrock-mantle" \
--user "$AWS_ACCESS_KEY_ID:$AWS_SECRET_ACCESS_KEY" \
-H "x-amz-security-token: $AWS_SESSION_TOKEN"
```

**For Claude Platform on AWS, use the `aws-external-anthropic` host.** The URL is `https://aws-external-anthropic.$AWS_REGION.api.aws/v1/messages/count_tokens`, and a workspace header joins the AWS credentials:

```bash
--aws-sigv4 "aws:amz:$AWS_REGION:aws-external-anthropic" \
--user "$AWS_ACCESS_KEY_ID:$AWS_SECRET_ACCESS_KEY" \
-H "x-amz-security-token: $AWS_SESSION_TOKEN" \
-H "anthropic-workspace-id: $ANTHROPIC_AWS_WORKSPACE_ID"
```

**Telling the two AWS options apart.** AWS SigV4 signing is common to both, so it does not identify the platform. These details do:

| | Amazon Bedrock | Claude Platform on AWS |
|---|---|---|
| Host and signing name | `bedrock-mantle` | `aws-external-anthropic` |
| Path | `/anthropic/v1/messages/count_tokens` | `/v1/messages/count_tokens` |
| `anthropic-workspace-id` header in the call | not sent | sent |